Three good answers in a row from Claude about tent availability convince a camping gear rental shop's manager that the new backup machine works. The developer isn't sure, since the original machine is still running.

The doubt is justified. On a Claude Enterprise MCP tunnel with more than one install, any connected tunnel client can receive a request, so the first host may have handled all three calls. The evidence has to come from the added Docker Compose host itself.

There the developer starts the stack and then checks the connection:

```bash
docker compose up -d
```

Next, she tests the tunnel with a tool call and repeats it until this host's own `mcp-proxy` log shows `request completed` with status `200` or `202`. An entry in the first host's log doesn't confirm anything about the new one.